A pub-quiz platform generates huge numbers of short answers that it checks against a stored answer key. It also has an agent that works through many steps to assemble themed quiz nights. The owner wants both on the smallest Claude model.

Only the first job suits it. In Anthropic's runs, the smallest model answered knowledge questions at a fraction of the cost per question of the model one tier below Claude Fable 5.1, but with markedly lower accuracy. That profile fits high-volume work with checkable outputs, where something like the answer key catches wrong results. It does not fit long agentic loops.

On the Claude API, the owner can test the smallest model on the short answers and price it by cost per completed task, counting failures and retries. The multi-step agent should stay on a stronger model.